Deciding which variances deserve investigation requires a definition of materiality. One option is a set dollar amount (for example $50K or $100K), and another is a set percentage (for example 10% or 15%). A third combines the two, so that crossing either limit is enough. A fourth scales the limits line by line according to each item's size and volatility. These four methods, called fixed dollar, percentage, combined and scaled, are the common approaches listed in the financial-statements skill of Anthropic's finance plugin.